**In an `org_external_storage_updated` activity, `previous_value` and `current_value` are identical. Bug?**

That is expected. In the Compliance API feed (`GET /v1/compliance/activities`), the optional `updates` array on `org_external_storage_updated` lists the fields the update set, including any that were set to the value they already had. An entry therefore does not prove that the value changed, so compare the two values yourself.

Each entry has a `type` naming the External Storage field, either `"display_name"` or `"unspecified"`. Its `current_value` is the value after the update and is absent when the field has no value. Its `previous_value` is the value before the update and is absent when the field had no value.